Creating a Zoom data export or deletion request, and canceling a data deletion request, are absent from the read permission `data_request:read:admin`. Both appear under its write counterpart, which also repeats the read scope's three APIs (request history, downloadable export files, and the download link for a data access request file). The classic OAuth scopes reference of the Zoom plugin in `anthropics/knowledge-work-plugins` gives that Zoom Account scope as `data_request:write:admin`, for creating and modifying data requests.